# Handoff memo for the next owner of the monthly Claude cost export

You are inheriting a job that pulls reports by project and project tag from the Usage and Cost Analytics API, under the beta header `analytics-usage-cost-2026-08-24`. Here is what I learned while running it.

**I never label a month as final.** The API has no date for that. I once trusted `data_refreshed_at` because it fell after the month's end and the rows added up, but a month can meet both conditions and remain incomplete.

**When old rows differ, I check the organization's total.** A different total tells me that usage and cost changed under the data freshness rules. An unchanged total fits the other main cause, which is that some usage from before December 15, 2026 (UTC) switched projects.

**I inspect filtered results for size.** An empty result has two suspects: a value typed in the wrong case, as values are case-sensitive, or a value attached to a tag key that we haven't created. A result that contains all usage has another suspect, an empty entry on a tag key that we haven't created.

**Missing names for `claude_proj_` IDs can come from the date range.** Get Chat Project Usage skips any project without chat activity from `starting_date` to `ending_date`. When a name is absent, I repeat the call over a longer range, which may begin as far back as January 1, 2026. This works only when the project had chat activity outside the original range.